Why does `oauth_conditional_access` depend on a person's input in claude.ai Security posture when `sso_enabled` is checked automatically? The difference is visibility. Anthropic is unable to read some recommended settings, and configuration held in the console of a different vendor is a typical case. Someone has to supply the result by making an attestation, a recorded statement of how the organization stands. Security posture calls a control decided this way a manual control.